**Memo to finance: why some refusal retries on the Claude API show no savings**

You asked why retried requests cost different amounts. Our service uses fallback credit, a beta feature (header `fallback-credit-2026-07-01`). When claude-sonnet-5-5 refuses a request, we retry on a fallback model and attach a token from the refusal to claim a credit. Four situations explain the variation.

1. **No token was issued.** A `null` token most often means that the request read nothing from the cache. A token field that is absent altogether points to our side: the first request needs the beta header. Either way, the retry goes out with no token.

2. **The retry worked and the credit didn't.** A successful response can still report `not_applied` in `usage.fallback_credit.status`, with `reason` naming the check that failed. Engineering can often correct the retry and redeem within 5 minutes.

3. **The credit applied to part of the input.** A status of `redeemed` covers only what the first model read from its cache. A cache write on the same retry is therefore not by itself a billing mistake.

4. **Server tools ran twice.** Server tools are tools that run during the API request. If they ran before the refusal, the token is redeemable only by appending the refusal's assistant content and continuing that partial response. A request that also set an output format or forced a tool can't be retried in either form, so its token is unusable. Retrying without the token runs those tools again and bills them again. For this reason our service shows the cost or the error to the caller in that case.